During an on-call shift, Ravi needs a quick terminal check of which workspaces a federation rule is enabled in, without writing a program. A single curl command to the Claude API's beta List Federation Rule Workspaces endpoint does it:

```bash
curl https://api.anthropic.com/v1/organizations/federation_rules/$FEDERATION_RULE_ID/workspaces \
    -H 'anthropic-version: 2026-10-21' \
    -H "Authorization: Bearer $ANTHROPIC_API_KEY"
```

He sets `FEDERATION_RULE_ID` to the rule's ID. Despite its name, the `ANTHROPIC_API_KEY` variable must hold an OAuth access token with the `org:admin` scope, obtained from `ant auth login --scope org:admin` or a workload identity federation rule. Admin API keys are not accepted.

All explicit per-workspace enablements come back in one response. If the rule uses `applies_to_all_workspaces` or a legacy single `workspace_id`, Ravi checks those fields on the rule itself.